**`org_uuid` in List Compliance Roles**

`org_uuid` is the only path parameter of the List Compliance Roles endpoint in the Claude Compliance API. It is a string, and its value is the UUID of the organization whose roles the request lists. It sits between `organizations` and `roles` in the URL:

```
GET /v1/compliance/organizations/{org_uuid}/roles
```

The endpoint's other parameters, `limit` and `page`, are optional query parameters and are not part of the path.